Noor is the only engineer at a specialty coffee importer. The owner wants an assistant that opens price spreadsheets, looks up harvest news online and runs a short script to compare suppliers. Her task list so far is all plumbing: a loop that calls the model, an isolated place to execute code, and glue for each tool.

Claude Managed Agents removes those items. This beta product supplies the harness and infrastructure for running Claude as an autonomous agent, so there is no agent loop, sandbox, runtime or tool execution layer to build. In the fully managed environment, Claude can read files, run commands, browse the web and run code securely.

What remains for Noor is configuration. She defines an agent (model, system prompt, tools), creates an environment, starts a session and sends the comparison request as an event.